The `order_by` parameter of Claude's Usage and Cost Analytics API (beta) chooses the metric that ranks rows, and that ranking spans the whole requested range with the largest row first. Sending `order=asc` reverses it. Chronological output is not the default: a time series requires `order_by=time` and `time_bucket_width` together. This Python SDK call ranks models by output tokens:

```python
import anthropic

client = anthropic.Anthropic()

rows = client.beta.organization.analytics.usage.list(
    starting_at="2026-09-01T00:00:00Z",
    ending_at="2026-10-01T00:00:00Z",
    group_by=["model"],
    order_by="output_tokens",
)
```